**How can my code tell that Claude Fable 5.2 declined a request?**

*I'm new to the Claude API. Do I have to scan the reply text for apologies to spot a refusal from Claude Fable 5.2?*

No text matching is needed for a safeguard refusal. Claude Fable 5.2 runs safety classifiers that can decline a request, and the response reports that outcome in structured fields. A declined request returns `stop_reason: "refusal"`. A second field, `stop_details.category`, names the refusal category, meaning the kind of concern behind the decline, such as `cyber` or `bio`.

Check `stop_reason` first. If its value is `"refusal"`, read `stop_details.category` to learn which category applied. That field can be `null`, which happens when the refusal doesn't map to a named category.